Agentic browser use is the name for a capability in some Claude products, including Claude Duet: the product works through a web browser that Anthropic hosts and completes tasks at the direction of a user. The browsing happens on that user's behalf. Only some Claude products have this capability, and Claude Duet is one of them.